SEP-2322, titled "Multi Round-Trip Requests" and abbreviated MRTR, is a Standards Track proposal for the Model Context Protocol (MCP). It was created on 2026-02-03 and has reached Final status. Because it is Final, the document is preserved as a historical record of the design as it was accepted. Changes made to MCP after finalization do not appear in it. For authoritative requirements, implementers should consult the current MCP specification and its changelog instead of relying on the text of SEP-2322.